**Lab exercise: steer one turn of adaptive thinking with the Claude Python SDK**

*Goal.* Send the same question three ways and compare the answers. Adaptive thinking, in which Claude decides per request whether and how long to think, is requested by setting `thinking` to `{"type": "adaptive"}` in the Messages API. That setting works both on models that think by default and on those that think only when asked.

```python
client = anthropic.Anthropic()

question = "Two services write to the same row. How could an update get lost?"
endings = [
    "",
    " Please think hard before responding.",
    " Answer directly without deliberating.",
]

for ending in endings:
    response = client.messages.create(
        model="claude-opus-5-6",
        max_tokens=16000,
        thinking={"type": "adaptive"},
        messages=[{"role": "user", "content": question + ending}],
    )
    for block in response.content:
        if block.type == "text":
            print(block.text)
```

*Step 1.* Run the script. The two sentences placed at the end of the user message steer only that turn. In a conversation with a cached prompt, they leave the cached prompt as it is.

*Step 2.* Look at the inner loop. It prints only text blocks and assumes nothing about the rest, because adaptive thinking starts over for every request and a response may or may not include a thinking block. The same rule holds in a tool loop, where Claude can think before the first call, after any result, or never.

*Step 3.* Decide whether your application needs steering. Four signs say that it does: long reasoning on requests that don't need it, a fast and shallow answer where care was needed, a conversation in which only some turns are hard, or a model that answers without thinking unless asked.